Greenhouse controllers at a tomato grower report to a Go daemon on AWS, and the owner wants a plain-language daily digest. The developer imported a single Anthropic package and is unsure where the AWS client lives.

A Go program for Claude in Amazon Bedrock (the `bedrock-mantle` endpoint) uses two imports, the main SDK package and its `bedrock` package:

```go
import (
	"context"

	"github.com/anthropics/anthropic-sdk-go/v2"
	"github.com/anthropics/anthropic-sdk-go/v2/bedrock"
)
```

`bedrock.NewMantleClient` returns an error along with the client, and the program checks it before going on:

```go
client, err := bedrock.NewMantleClient(
	context.Background(),
	bedrock.MantleClientConfig{AWSRegion: "us-east-1"},
)
if err != nil {
	panic(err)
}

message, err := client.Messages.New(context.Background(), anthropic.MessageNewParams{
	Model:     "anthropic.claude-opus-5-5",
	MaxTokens: 1024,
	Messages: []anthropic.MessageParam{
		anthropic.NewUserMessage(anthropic.NewTextBlock("Hello, Claude")),
	},
})
```

The request types come from the main package. `anthropic.MessageNewParams` carries the Claude Opus 5.5 model ID, the token limit and the messages to `client.Messages.New`, whose own error should be checked the same way.